A platform engineer named Chen builds a page that previews each project's Claude Code configuration. Values that his organization delivers from the server never appear in the preview, and he suspects a bug.

It is expected behavior. The page uses `resolveSettings()` from the TypeScript Agent SDK, an alpha function (its API may change before stabilization) that merges settings without spawning the Claude CLI. It doesn't fetch server-managed settings. To include them, Chen passes the payload from `/api/claude_code/settings` as `options.serverManagedSettings`, which defaults to `undefined`.

```typescript
import { readFileSync } from "node:fs";
import { resolveSettings } from "@anthropic-ai/claude-agent-sdk";

// A saved payload from /api/claude_code/settings
const payload = JSON.parse(readFileSync("payload.json", "utf8"));

const { effective } = await resolveSettings({
  cwd: "/path/to/project",
  serverManagedSettings: payload,
});
```

Non-restrictive keys in that payload pass through unfiltered. Obtaining the payload remains the job of Chen's own code.